**A subagent in Claude Code finished and dropped off my task list, and now I have a follow-up question for it. Is it gone for good?**

No. Open `/tasks` and look for the "Earlier in this session" row, which Claude Code 2.1.319 (November 6, 2026) added. That row lists the subagents that have finished. From there you can reopen one and send it a message, even after it has left the list. This also holds after a restart, so restarting Claude Code doesn't keep you from going back to the finished subagent with your follow-up.